A team that wants Claude connected to its deal and account history can find a plugin for that purpose in the Claude marketplace. The history it reaches is described as every email, meeting, call, and record in the team's CRM (customer relationship management) system. That plugin is Backstory, presented with the tagline "Get answers on every deal" at the address claude.com/marketplace/plugins/backstory.